If Claude Code no longer asks before sessions from an earlier sign-in share their history with your current account, that is the effect of having selected **Continue, and don't ask again** in the "This session belongs to another account" dialog. That choice covers your other sessions from the original sign-in too. To bring the dialog back, open `~/.claude.json` and delete the key named `approvedAccountMoves`.